`hiring_decision.md`, a sample report in the claude-cookbooks chief of staff agent example, sorts eight risks for the made-up company TechStart Inc into financial, operational and market categories under the heading "Risk Factors". Every risk carries an impact level, a probability and a mitigation. "Management Bandwidth", for instance, is rated MEDIUM impact at 60% probability, with hiring an Engineering Manager before or concurrent with the engineers as its mitigation. A closing Risk Mitigation Dashboard gives each category an overall level, priority actions and an owner: CFO for financial, VPE for operational and CEO/VPE for market. The ratings are sample data.